**Q: Did the MCP tasks proposal change what progress notifications cover? I'm wondering whether they were meant to outlive the request.**

SEP-1686, the Model Context Protocol tasks proposal created 2025-10-20, kept progress notifications tied to the initial request's lifecycle. Progress tokens must be associated with an in-progress "operation", a term not formally defined but understood as bounded by a request/response pair. Had the server returned task metadata in a synchronous response, progress would have needed to continue afterward, stretching "operation" to tasks that outlive that pair.

Signaling with `notifications/tasks/created` avoided the expansion. Future task-based progress can be associated through the `modelcontextprotocol.io/related-task` metadata key, and the authors recommended that a later SEP clarify "operation". SEP-1686 is a historical record of the experimental tasks feature in the `2025-11-25` specification.